A competitor-pricing report with prices current as of the run date depends on reading the live web. A Claude Managed Agents agent created with its web tools switched off is not set up for that job. Turn them on only when the described work needs the web, as this one does. The tools to enable on the agent are `web_search` and `web_fetch`, written in Python as `{"name": "web_search", "enabled": True}` and `{"name": "web_fetch", "enabled": True}` in the `configs` list of `agent_toolset_20260401`.